When sign-up stopped working, Claude identified a backend change as the cause, estimated how large the impact was, pointed to the team responsible for the fix, and put up a draft pull request to make the app fail softly until then. The company had originally let Claude speak in Slack only when mentioned, and it saw its largest gains after letting Claude step in unprompted. That company is the fintech startup Kikoff, whose use of Claude Tag is profiled in Anthropic's November 2026 guide for startups.